Felix, Rogo's agent orchestrator for financial workflows, typically starts from a user's guidance and raw inputs: financials, documents, a banker brief, or other data room materials. As Rogo's Head of Product Strib Walker described it, research is then conducted within the platform, and financial data is pulled and substantiated directly from the inputs. Supporting materials and backups are built alongside the core narrative, after which Rogo shells out the deck and populates it. Because the output is almost always a deck or a financial model, Rogo needed structured PowerPoint and Excel output at institutional quality.